A parking-app developer reaches the agent server for the dispute-triage agents at an internal address. The example commands for managing worker credentials all point at localhost, and she asks whether a tunnel is mandatory.

It isn't. The key commands of `cma-server-admin`, the admin CLI for self-hosted Claude Managed Agents, take three shared flags: `-base-url` for the server address, `-env` for the environment's ID, and `-key-file`. With `-key-file -`, you pipe in the server API key from `ANTHROPIC_API_KEY`:

```bash
echo "$ANTHROPIC_API_KEY" | ./cma-server-admin list-keys \
  -base-url http://127.0.0.1:8400 -env env_01595EKxaaTTGwwY3kyXdtbs -key-file -
```

The address `http://127.0.0.1:8400` depends on a port-forward that stays running in another terminal. Anyone who reaches the server at a different address passes that address as `-base-url` and needs no port-forward. `mint-key` and `revoke-key` use the same three flags.